The Rally MCP plugin (rally-mcp) in the Claude marketplace includes messaging tools among those it lists. They are `draft_message`, `edit_study_message_template`, `cancel_message_campaign` and `get_participant_email_activity`. The plugin connects Rally to an agentic recruitment workflow, and its listing says all access respects the user's existing Rally permissions.